**Q: In a Claude Managed Agents session override, is leaving a field out the same as sending null?**

No, they do different things. The `agent_with_overrides` form, which changes an agent's configuration for a single session, treats each overridable field in one of three ways:

- Omitted: the session inherits the value from the agent version you referenced.
- `null`, or `[]` for list fields: the session runs with the field cleared.
- A value: it replaces the agent's value in full.

Clearing works without restriction for `system` and `skills`. The other three fields have exceptions that return a 400 error. `model` can never be cleared, `tools` can't be cleared while the session has skills, and `mcp_servers` can't be cleared while an `mcp_toolset` in the effective tools references one of the agent's servers.